Dara writes prompts for an online bookshop's assistant. The team is moving it onto a reference design where procedures are packaged separately for a single model, and she is planning her week. She wants to know whether those packaged procedures get rewritten as they come across.

They do not. In the anthropics/commerce-agents reference, one model owns each conversation and procedures are held as skills, in each role's `skills/` directory. When the `/review-commerce-agent` command of the commerce-builder Claude Code plugin converts an existing commerce agent onto that reference, its Step 4 says: "Skills are copied unchanged." Code modules are handled differently. On Python a module is imported from the reference package and the agent's own is retired, and in another language it is ported under the same name. Dara can expect the skills in her project to match the reference as copied.